**Found a typo and an obsolete entry in a memory store we archived last spring. Can I fix either one?**

You can remove the obsolete entry, but you can't correct the typo in place. An archived Claude Managed Agents memory store rejects writes, and it can't be attached to new sessions. Three kinds of API access keep working: reading, deleting and redacting.

That means `DELETE /v1/memory_stores/{memory_store_id}/memories/{memory_id}` remains available for the obsolete memory, while an update to a memory's `content` is a write. Reopening the store is not an option, because there is no unarchive operation. Since reads still work, you can fetch the text and create a corrected memory in a store that isn't archived. These beta calls use the header `agent-memory-2026-07-22`.